Assessing whether a patent might block a product takes more than its number. The record needs jurisdiction, any differing application number, title, assignee, inventors, priority, issue and expiration dates, and maintenance fee or in-force status. On the claims side it needs independent and dependent counts, the independent claims as issued and relevant post-grant amendments. History matters too: IPRs (inter partes reviews), PGRs (post-grant reviews), reexaminations, litigation, PTAB outcomes, and file wrapper highlights like prosecution disclaimers, narrowing amendments and scope statements. Capturing all this for every relevant patent, whether found or supplied, is what the `fto-triage` skill in Anthropic's ip-legal plugin instructs Claude to do.